**Reading a request line by line: the text editor tool in the Python SDK**

Four arguments are enough to hand Claude a file editor through the Messages API:

```python
import anthropic

client = anthropic.Anthropic()

response = client.messages.create(
    model="claude-opus-5-6",
    max_tokens=1024,
    tools=[
        {
            "type": "text_editor_20250728",
            "name": "str_replace_based_edit_tool",
            "max_characters": 10000,
        }
    ],
    messages=[
        {
            "role": "user",
            "content": "There's a syntax error in my primes.py file. Can you help me fix it?",
        }
    ],
)
```

**`model`.** The value must be a model that supports the text editor tool:

- Opus: `claude-opus-5-6`, `claude-opus-5-5`, `claude-opus-5`, `claude-opus-4-8`, `claude-opus-4-7`, `claude-opus-4-6`, `claude-opus-4-5-20251101`
- Sonnet: `claude-sonnet-5-6`, `claude-sonnet-5-5`, `claude-sonnet-5`, `claude-sonnet-4-6`
- Haiku: `claude-haiku-5-5`, `claude-haiku-4-5-20251001`
- Fable: `claude-fable-5-2`, `claude-fable-5-1`, `claude-fable-5`
- Mythos: `claude-mythos-5-2`, `claude-mythos-5-1`, `claude-mythos-5`, `claude-mythos-preview`

**`max_tokens`.** This example sets it to 1024.

**`tools`.** One entry in this array provides the text editor tool, and the entry shown has three fields. The `type` field selects a version of the tool, here `text_editor_20250728`. The `name` field is `str_replace_based_edit_tool`. The two strings look unrelated, so it helps to memorize them as a pair. The third field, `max_characters`, is optional and controls truncation when large files are viewed; the example uses 10000. Only `text_editor_20250728` and later versions of the tool are compatible with `max_characters`, so the field should be left out of a definition that uses an earlier version.

**`messages`.** The user turn describes a problem that may require examining or modifying a file, in this case a syntax error in `primes.py`.